**Claude Sheets as a data source**

A sheet made in Claude Sheets can't serve as a data source for docs, decks, or dashboards. Claude Sheets is the spreadsheet built into Claude, in beta on Pro, Max, Ultra, Team, and Enterprise plans. This limit is one of two that concern live data; the other is that sheets can't pull live data from connected apps. To take a sheet's contents elsewhere, export it as an .xlsx or CSV file, or use "Send to."